A formula in a homework-feedback tool's dashboard reads "input plus cache reads plus cache writes plus output." The tool sends the same grading rubric to the Claude API repeatedly through the prompt cache, and the developer wanted no token left out.

That formula counts cached tokens twice. On Claude OpenTelemetry spans, the steps recorded in a trace, `gen_ai.usage.input_tokens` already includes the tokens read from and written to the prompt cache, so the cache attributes must not be added. The corrected total is:

```text
gen_ai.usage.input_tokens + gen_ai.usage.output_tokens
```

Among API spans, the sum runs over `anthropic.model_request`, `anthropic.compaction` and `anthropic.session.outcome_evaluation` only, because a request's tokens can appear on several of its spans.